Of the many Claude models tried inside Devin, Cognition's AI software engineer, the first one judged safe to leave working overnight was Claude Fable 5, as reported in a July 10, 2026 article on claude.com. That verdict came from someone who had run nearly every Claude model in the product and whose team trains and tests Devin's models: Cognition's SVP of Research, Silas Alberti.